The supplier-quote-request skill of Claude for Manufacturing holds that "The recommendation is not a decision." It tells Claude never to write *awarded*, *selected*, *chosen* or *placed* about a bid that the buyer has not chosen, and never to draft an award notice before the buyer has chosen. A remark such as "Pursue Example Finishing" is a next step and not a selection. A selection is recorded only when the buyer says they are going with a bid, with their name.